**`ln -s AGENTS.md CLAUDE.md` for Claude Code**

This command makes `CLAUDE.md` a symlink to `AGENTS.md`, and it prints nothing when it succeeds:

```bash
ln -s AGENTS.md CLAUDE.md
```

Use it when you have no Claude-specific content to add. Claude Code reads `CLAUDE.md` through the link, so Claude receives the contents of `AGENTS.md`. Editing works differently: the Edit and Write tools refuse to write through a symlink, and their refusal points Claude to the link's target, `AGENTS.md`. If anyone working on the repository uses Windows, choose an `@AGENTS.md` import in `CLAUDE.md` instead.